A chat interface that should display words during generation needs more than the standard response events of Claude Managed Agents (beta). Those events, of type `agent.message`, hold their text back until the underlying model request is complete, so output shows up after each request ends. The feature for showing text earlier is response previews with event deltas.